**The shell has been restarted, and Claude hasn't heard yet**

Killing a hung command cleans up the application's side, but Claude sees nothing until the next request brings a result for its bash tool call. The application should report that the deadline passed, and should flag the call as a failure instead of presenting the text as ordinary output. On the Claude API, the vehicle is an error `tool_result`, carried in a message whose role is `user`:

```json
{"type": "tool_result", "tool_use_id": "toolu_01A09q90qw90lq917835lq9", "content": "Error: command did not finish within 30 seconds", "is_error": true}
```

The `tool_use_id` is the ID of the call that timed out.